**`StdioClientTransport` and `connect` in the TypeScript MCP SDK**

`StdioClientTransport`, part of the TypeScript SDK for the Model Context Protocol (MCP), version 2.0.0 or higher, takes the command that starts an MCP server. Passing the transport to the client's `connect` method does three things: it launches the server as a subprocess, communicates with it over stdio (standard input and output), and agrees a protocol version with it. In the "Build an MCP client" tutorial's `MCPClient` class, that connection remains open until the class's `cleanup` method closes it.

```typescript
import { StdioClientTransport } from "@modelcontextprotocol/client/stdio";

this.transport = new StdioClientTransport({
  command: serverCommand[0],
  args: serverCommand.slice(1),
});
await this.mcp.connect(this.transport);
```